Every time Dominik looks for a bike repair shop or a weekend market, he begins his message to Claude Pro with a sentence naming his town, out of habit from other tools. He asks a friend whether Claude could work that out itself.

Web search is a Claude feature that benefits from location data. On consumer plans such as Claude Free, Pro and Max, when someone asks Claude to find local results through web search, Claude may use their IP address to determine a location at the city/region level. Dominik can ask for "bike repair shops near me" and Claude may place him from his IP address. Because the estimate is only coarse-grained, it reflects a city or region. It also depends on this optional use being left on: if he has disabled it in his privacy dashboard, web search is not enhanced with that location data.